A lawyer on a company's internal legal team finds that generic legal software ignores how her department works. Her company has its own rules for deals, she answers to colleagues in many departments, and the acceptable level of risk changes from matter to matter. GC AI, one of the founder stories in Anthropic's guide "The Founder's Playbook: Building an AI-Native Startup," was built around that reality. Its founders drew on their domain expertise to create a responsive legal platform powered by Claude and designed for how in-house teams actually operate. The guide names three things the platform accounts for: company-specific playbooks, cross-functional stakeholders, and variable risk tolerance thresholds.